**Can I read what people typed in their Claude sessions from the audit logs? We're on Enterprise with the unified HIPAA configuration.**

Audit logs won't show you that, because they don't include session content. They record administrative changes, and applying the unified HIPAA configuration is one example.

To monitor the sessions themselves, look at the Compliance API, which must be on for your organization. It reads chat activity, and local Claude Code and Cowork sessions for up to 30 days or your retention period if that's shorter, and it also reads cloud sessions. Claude Code sessions aren't captured while you have zero data retention (ZDR) for Claude Code.